**How to Queue Zoom Recording Uploads with Bull**

These steps follow the Recording Download Pipeline guide in the partner-built Zoom plugin (anthropics/knowledge-work-plugins repository). In its queued version, the webhook handler records work as jobs, and a queue processor performs the transfers.

**Step 1: Create the queue.** Bull is a job queue backed by Redis, loaded from the `bull` package. The queue is named `recording-uploads` and connects to the address in `REDIS_URL`, with a placeholder address as fallback.

```javascript
const Queue = require('bull');
const recordingQueue = new Queue('recording-uploads', process.env.REDIS_URL || 'redis://YOUR_REDIS_HOST:6379');
```

**Step 2: Define the processor.** The `process` handler takes `file`, `meetingUuid` and `topic` from `job.data` and hands them to `downloadWithRetry`, the guide's function that retries an S3 upload with `async-retry`.

```javascript
recordingQueue.process(async (job) => {
  const { file, meetingUuid, topic } = job.data;
  return await downloadWithRetry(file, meetingUuid, topic);
});
```

**Step 3: Add jobs from the webhook.** When Zoom sends a `recording.completed` event, the `/webhook` route reads `uuid`, `recording_files` and `topic` from `payload.object`. It adds one job per recording file and then replies with HTTP 200.

```javascript
app.post('/webhook', async (req, res) => {
  if (req.body.event === 'recording.completed') {
    const { uuid, recording_files, topic } = req.body.payload.object;
    for (const file of recording_files) {
      await recordingQueue.add(
        { file, meetingUuid: uuid, topic },
        { attempts: 3, backoff: { type: 'exponential', delay: 5000 }}
      );
    }
  }
  res.status(200).send();
});
```

The second argument to `add` holds the job options: three attempts, with an exponential backoff whose `delay` is 5000. These job-level retries sit on top of the retries that `downloadWithRetry` already makes.